**Agent names: 256-character limit**

Agent names in Claude Code were limited to at most 256 characters by version 2.1.292, released October 6, 2026. An agent name longer than that is rejected. The same threshold applies to the `name` given by a skill or by a plugin file, but the outcome differs there: an over-long `name` is ignored rather than rejected.